Preparing a market brief takes a consultant two very different kinds of effort: gathering material on an industry, then writing it up. He wonders whether Claude Cowork can give each part to a dedicated helper instead of treating it all as one undivided piece of work.

The feature that matches is the subagent. A subagent is a purpose-built helper that a skill can spin up to handle one part of the work in its own context. For the market brief, a skill could use a research subagent for the research step and a drafting subagent for the drafting step.

Subagents can be part of a Claude Cowork plugin, which is a packaged set of skills built around a job. The plugin bundles its skills along with the connectors and subagents they depend on, so the helpers come in the same package.